**The life of a Message Batch, in four stages**

Claude's Message Batches API (`POST /v1/messages/batches`) separates submitting work from reading answers. In the Anthropic Python SDK, a complete run has four stages.

First, the program prepares a list of `Request` objects, each with a `custom_id` chosen by the developer and the parameters of one Messages API call. Second, it submits the list with `client.messages.batches.create(requests=requests)`. Third, it waits, calling `retrieve()` repeatedly with a `time.sleep` between calls until `processing_status` equals `"ended"`. Most batches finish within 1 hour, and the maximum is 24 hours. Fourth, it iterates the results.

```python
batch = client.messages.batches.create(requests=requests)

while True:
    batch = client.messages.batches.retrieve(batch.id)
    if batch.processing_status == "ended":
        break
    time.sleep(10)

results = {}
for result in client.messages.batches.results(batch.id):
    if result.result.type == "succeeded":
        msg = result.result.message
        results[result.custom_id] = next((b.text for b in msg.content if b.type == "text"), "")
```

The fourth stage deserves a close reading. The type check comes first, since a request can also end as `"errored"`, `"canceled"` or `"expired"`. For a success, the message is at `result.result.message`. Its `content` is scanned for the first block whose type is `"text"`, and the `""` argument to `next()` supplies an empty string when no such block exists. Storing that text under `result.custom_id` ties each answer to the request that produced it.

A batch can also be stopped after submission. Calling `client.messages.batches.cancel(batch.id)` returns a batch object whose `processing_status` is `"canceling"`.